**Am I right that Windsor.ai for Paid Media can pull Quality Score for Bing as well as Google, and demographic splits for Facebook?**

Yes on both counts. For Google Ads and Microsoft Ads (Bing), the plugin reports search terms, keywords, impression share and Quality Score. For Meta Ads, which covers Facebook and Instagram, it reports results by age, gender, country and placement, together with creative and lead metrics. These platform-specific reports are named in the plugin's Claude marketplace listing alongside its general reporting on spend, clicks and conversions by platform, campaign, ad set and ad.